Twelve kinds of mistake are worth checking for in a journal entry. An entry may be unbalanced or duplicated, or have the wrong period, sign or account. It may lack a reversal or an intercompany elimination, carry a stale accrual or a round-number estimate, use an incorrect foreign exchange rate, or contain a capitalization or cut-off error. This list is headed "Common Errors to Check For" in `journal-entry-prep`, a skill in Anthropic's finance plugin.